# The trust model behind Sentry autofix on Managed Agents

In Anthropic's Sentry autofix quickstart, a host server starts a Claude Managed Agents session for each new Sentry issue, and the agent reproduces and fixes the bug in a clone of the repository. The design rules in its CLAUDE.md begin from one condition: the agent's shell has the permission policy `always_allow`, and it reads text that an attacker can write. Any change that could widen the agent's reach therefore deserves the scrutiny of handing a stranger that capability. The named examples are a new `allowed_hosts` entry, an enabled web tool, `update_issue`, and `execute_sentry_tool`.

Sensitive decisions stay with the host. A host-side tool is a custom tool that the agent calls and the server answers, such as `open_pull_request`. These tools decide the repository, the base branch and the issue link themselves, and never accept them from tool input. Logging follows a related rule: the host records tool names and never tool inputs, since those inputs are derived from production error data.

The Sentry credential has two bounds. One is the tool allow-list in `agent.yaml`, which can drift in the Console. The other is `SCOPES` in `src/sentry-login.ts`, which asks for less than the Sentry MCP server advertises, and the login script refuses any token that reports more.

Human review is the last control. Anyone who can trigger an error can start a session. A pull request already has a reviewer in front of it, but a feature-flag change has none unless one is added. For that reason the optional tool that turns off a LaunchDarkly flag must wait for a person's approval. Without it, an outsider could switch off a feature by sending bad requests.